The overnight bookkeeping agent at a small accounting firm reconciles hundreds of invoices in one run. To stop the conversation from growing without bound, it relied on an SDK option that shrank the history on the client once it passed 100,000 tokens:

```python
runner = client.beta.messages.tool_runner(..., compaction_control={"enabled": True, "context_token_threshold": 100_000})
```

That line breaks on version 1.x of the `anthropic` Python SDK. Client-side compaction, the `compaction_control` argument of the beta tool runner, was removed in favour of server-side compaction, where the Claude API does the condensing. The agent opts in with a beta flag and a context-management edit:

```python
runner = client.beta.messages.tool_runner(
    ...,
    betas=["compact-2026-01-12"],
    context_management={"edits": [{"type": "compact_20260112", "trigger": {"type": "input_tokens", "value": 100_000}}]},
)
```

The old threshold becomes the trigger value, for which the API minimum is 50,000.